Any answer given during setup of Anthropic's corporate-legal plugin can be changed later. To repeat the whole interview, the user runs `/corporate-legal:cold-start-interview --redo`. Adding or refreshing one module takes the flag `--module [m&a | board | public | entities]`, and confirming which integrations are connected takes `--check-integrations`. A quick change, such as a new threshold, an added jurisdiction or a renamed committee, can be made by hand in the plain text practice profile, stored at `~/.claude/plugins/config/claude-for-legal/corporate-legal/CLAUDE.md`.